**Briefing: the Acme Insurance sample manual in claude-cookbooks**

The anthropics/claude-cookbooks repository on GitHub holds a file at `cost_optimization/assets/policy_manual.md` that reads like an insurer's internal document. It is sample data. The file is a made-up auto claims adjudication manual for "Acme Insurance", and its form numbers, dollar thresholds, depreciation rates and labor caps are illustrations rather than real insurance rules.

**Claim intake.** Section 2 of the manual, "Claim Intake & Documentation Requirements", sets out the extra paperwork that each type of claim needs. The types include third-party liability, uninsured/underinsured motorist (UM/UIM), personal injury protection (PIP), rental and glass. A PIP claim at the fictional company, for instance, needs a completed Application for Benefits (form CLM-PIP-01) within 30 days of loss. After these lists come two sets of standards. One governs recorded statements, which the assigned adjuster takes rather than intake staff. The other governs the sworn Proof of Loss, form CLM-POL-9.

**Payout calculation.** Section 3, "Payout Calculation Rules", holds invented rules for working out a payment. It explains how a deductible is applied, subtracting it from the gross covered loss before payment, and lists three cases in which the deductible is waived. It defines Actual Cash Value (ACV) with the formula "ACV = Replacement Cost − Depreciation". Two tables follow. The first gives a depreciation method and a maximum for each category of wear part, such as tires, batteries and exhaust systems. The second caps hourly labor rates for body, refinish, mechanical and frame work in three regions.